`web_fetch` has to be listed in `tools` before a Messages API request can retrieve webpages or PDFs. With the Python SDK:

```python
client = anthropic.Anthropic()

response = client.messages.create(
    model="claude-opus-5-6",
    max_tokens=4096,
    messages=[{"role": "user", "content": "List the main points at https://example.com/research-paper"}],
    tools=[{"type": "web_fetch_20260318", "name": "web_fetch"}],
)
```

Managed Agents differ: the web fetch tool is already on by default in the agent toolset, but `max_uses`, `citations` and `cache_control` are absent there.